"Make a screen where managers approve expense claims" was the entire brief that a fintech developer gave Claude Sonnet 5. The result looked much like the marketing page the model had produced a week earlier, and it felt wrong for a dense financial tool.

On open-ended frontend and design briefs, Claude Sonnet 5 might settle into one consistent default visual style, a kind of house style. It can read well for some briefs, yet it can be a poor fit for dashboards, developer tools, fintech, healthcare, or enterprise apps. An expense-approval screen sits squarely in that group.

Two fixes work reliably. The developer can write a concrete alternative, naming colors, typography and layout, since Claude Sonnet 5 follows explicit specs precisely. Or the prompt can have the model propose several visual directions before building, so that a person picks one. Generic remarks tend only to shift the palette.